If a Claude Messages API request with `thinking: {"type": "adaptive"}` comes back as a 400 error on Claude Haiku 4.5 or Claude Opus 4.5, the cause is that neither model supports adaptive thinking. To have them think, use budget-based extended thinking by setting `type` to `"enabled"` and adding the required `budget_tokens`. To run without thinking, omit the `thinking` field or send `{"type": "disabled"}`, both of which work on these two models.